**Ctrl+O and two new hints in Claude Code 2.1.326**

Ctrl+O shows hidden startup notices in Claude Code, Anthropic's agentic coding tool, as of version 2.1.326. Two hints came with that release as well. One appears in the empty prompt and says what to do after a request fails. The other is a footer hint reading `esc to stop`, displayed in a subagent's view where pressing Esc would stop the subagent.